**What are the numbers at the front of this thinking signature error?**

*Beginner here. The Claude API sent a 400 starting with `messages.` and some digits. Is that an error code?*

It's a location inside your own request. The full template of this `invalid_request_error` is:

```text
messages.{i}.content.{j}: Invalid `signature` in `thinking` block. The block is bound to a different conversation. Remove the block, or set `thinking.block_binding.prefix_mismatch_behavior` to "drop_block".
```

`messages.{i}.content.{j}` gives the position of the first thinking block that failed: `{i}` for the message and `{j}` for the block in its `content`. The block failed the prefix check, so compare `system`, `tools`, and the messages before it with what you sent when the model produced it. The `"drop_block"` option in the message needs the `thinking-binding-controls-2026-08-01` beta header.